**Getting tagged spend into your own finance tooling**

Does someone have to open claude.ai each time finance needs cost per code? No. A Claude Enterprise organization can pull the numbers into systems that it runs itself, broken down by claude.ai project and by the labels on those projects, such as `team` set to `legal`. If chat and session tags should be counted, as they are in the totals on the claude.ai spend page, your reports can be made to include them. The capability is reporting usage and cost by project and project tag. Project tags themselves are set through an Admin API that is in beta.